Batch actions borrow the response shape of parallel tool use but change the execution rule. In Claude's computer use toolset (`computer_toolset_20260801`), a batch action is a single response holding several member `tool_use` blocks, one per desktop action: for instance `left_click`, followed by `type` with `{"text": "pictures of cats"}`, followed by `screenshot` with `{}`. Run them one after another in the order they appear in `content`, never concurrently, since later actions usually depend on earlier ones.